Two kinds of finding concern the reach of a pull request to the Anthropic SDK for Ruby. One is a public name, parameter or option that is new but missing from the pull request's description. The other is altered behavior that remains in effect even with the pull request's feature turned off. Each earns an Important report under the review instructions in REVIEW.md of the anthropics/anthropic-sdk-ruby repository.